The Enterprise Admin API key is how a Claude Enterprise organization authenticates to the IP allowlist Admin API (beta). The primary owner creates it in claude.ai, inside the organization whose list is to be managed, and its reach ends at that organization's list. The key needs one of three scopes: `write:ip_allowlist` to both read and replace the list, or either `read:ip_allowlist` or `read:org_audit` to read it.